**Decision Guide: Does the GoCardless Plugin Fit Your Task?**

The GoCardless plugin in the Claude marketplace on claude.com exists for one kind of project: building integrations with the GoCardless payment API. The questions below compare a developer's task with what the plugin's listing says it does.

**Is the project a GoCardless integration?** If so, it matches the plugin's stated purpose, which is to give context-aware guidance for building GoCardless payment integrations directly from Claude.

**Does the task match one of the listed uses?** The listing names four:

| Your task | Use named in the listing |
|---|---|
| Writing the code that connects an application to GoCardless | Generate integration code |
| Giving customers a page on which to pay | Set up payment pages |
| Charging customers on a repeating basis | Handle recurring billing |
| Dealing with errors and keeping the integration secure | Follow best practices for error handling and security |

A single project can involve several rows. A developer building a subscription product, for example, could use the plugin for integration code, for a payment page and for recurring billing.

**Which tools does the plugin provide?** There are two, `integrate_with_gocardless` and `read_gocardless_resource`.

**Where is it added?** The listing at https://claude.com/marketplace/plugins/gocardless has an "Add to Claude" link that opens in a new tab.